# Pull request description: move the monthly equipment manuals to batches

**Summary.** This change sends our manual-writing job to the Message Batches API, which processes Messages requests asynchronously. The longest manuals use extended output, the batch-only beta feature for responses of up to 300,000 tokens, on Claude Opus 5.5.

**Cost.** Batch usage is priced 50 percent below standard API prices. Our manuals are output-heavy, and the discount covers output tokens just as it covers input tokens and any special tokens. Extended output requests fall under standard batch pricing.

**Timing.** Reviewers should not expect a fixed finish time. Duration depends on the size of the batch, current demand, and our request volume. Many batches complete early, but processing might take up to 24 hours, and a batch can expire without completing. A single 300,000-token manual can take over an hour by itself, so the job is planned around the 24-hour window and submitted well ahead of the publishing date.

**Access.** The batch and its results belong to the Workspace that created them. The publishing service must make its API requests in that Workspace. Editors can look in the Console if they have permission to view Workspace batches, although downloading results there can be disabled for the organization or per workspace.

**Retrieval.** Results stop being downloadable 29 days after `created_at`, no matter what `ended_at` says. A monthly cycle can be longer than that, so the job downloads results once processing ends instead of waiting for the next run.

**If something looks wrong.** Confirm first that the batch was not canceled and that it is under 29 days old.